The backlog at Tomás's small online-retail company never gets shorter. Small defects, modest feature asks from the support team, and slow pages pile up faster than his two developers can clear them, and the bigger projects keep slipping.

Niteshift, a cloud agent platform listed in the Claude Marketplace and powered by Claude, offers automations for this kind of routine work. The company names three categories it covers: bug fixes, feature requests and performance optimizations. These correspond to the defects, requests and slow pages on Tomás's list. According to Niteshift, a team sets up the automations once, and they then remove routine work from the engineering backlog. The setup is a one-time step in Niteshift's account, not something repeated for each ticket, and the benefit it claims is that this routine work leaves the engineers' queue.